**Q: Can I cover projection assumptions in a short paragraph, since the initiating-coverage skill already puts them in the Excel model?**

A: A short paragraph would fail the check. The quality checklist for the initiating-coverage skill (equity-research plugin, anthropics/financial-services) requires 2,000-3,000 words documenting all assumptions. It names four kinds: revenue growth assumptions by category and geography, margin assumptions with a bridge showing the drivers, working capital assumptions, and CapEx (capital expenditure) assumptions. Each assumption in the initiation report must also carry a specific quantification, so a purely qualitative description of growth or margins does not meet the requirement.